**How to compare effort levels in Claude Code on your own machine**

Effort is the Claude Code setting that tells the model how many resources, such as tokens and tool calls, to spend on a task. You can see its effect by giving one prompt to three separate fresh sessions at low, default and max effort. Each session gets its own empty folder, and all three folders sit outside any repo.

1. Launch the session for the current run.

```bash
# from an empty folder outside any repo

# run 1 · low
mkdir effort-low && cd effort-low && claude --effort low

# run 2 · default
cd .. && mkdir effort-default && cd effort-default && claude
# then run /effort auto

# run 3 · max
cd .. && mkdir effort-max && cd effort-max && claude --effort max
```

The second run starts with plain `claude`. Typing `/effort auto` inside that session resets effort to the model's default.

2. Paste this prompt, unchanged, in every run.

```
Write a script that converts a CSV file to JSON. Save it as csv_to_json.py in this folder. Test it on this CSV, saved as sample.csv:
name,team,start_date
Priya,Payments,2024-03-18
Marcus,Platform,2023-11-02
Lena,Support,2025-01-27
```

3. Wait until Claude hands the work back, run `/usage`, and write down the token total for the session. The command reports only on the session you are in, so you assemble the comparison yourself from three written numbers.

4. Run `/exit`, then return to step 1 and launch the next level.

On Enterprise plans an admin can set a maximum effort level per model. If you request a level above that cap with `--effort`, Claude Code runs at the cap and tells you so.